**Seeing a clinic's deadlines across all cases**

A law school clinic student or supervisor who wants one view of what is due across cases first needs three numbers: how many deadlines are active, how many are overdue, and how many fall due in the next 7 days. Those totals head the cross-case rollup built from the ledger file `~/.claude/plugins/config/claude-for-legal/legal-clinic/deadlines.yaml`. In the legal-clinic plugin (repository anthropics/claude-for-legal), the rollup comes from the `--report` mode of the `/deadlines` skill, which is also what runs when no mode flag is given.

```
/deadlines --report
```